Curators at a museum network already have one add-on for Claude in Slack and are asking for a second, a loan-tracking helper. The developer, working in Python, goes looking for an "add one" call.

With the Claude Tag API, which is in beta and only for Claude Enterprise organizations, both adding and removing go through `update` on a Claude Tag Bundle, the object that gives Claude tools in Slack. She passes the complete list she wants, built from a fresh read, and it replaces the existing one:

```python
client = anthropic.Anthropic()

result = client.beta.organization.claude_tag.bundles.plugins.update(
    "capp_011CZkZjLP1cWxj5EtMmdgbq",
    plugin_ids=["plugin_01Hq3vX8kZcN2mB7pR4tY9wL", "plugin_01Mr2wP7sU3aJ8vX5cY6nS9t"],
)

for plugin_id in result.plugin_ids:
    print(plugin_id)
```

The first ID keeps the existing plugin, and the second adds the new one. Any ID she omits is removed. The response's `plugin_ids` holds the new list. Her Enterprise Admin API key needs the `write:claude_tag` scope.